**Q: We've had a Claude Console account for ages and just subscribed to Claude Platform on AWS through AWS Marketplace. I assume our old API keys carry over into Claude Code?**

They don't. Subscribing through AWS Marketplace creates a new Anthropic organization that is tied to your AWS account. That organization is separate from any organization you already have with Anthropic, and credentials don't transfer from one to the other. When you point Claude Code at Claude Platform on AWS, both the workspace ID and any API key must come from the AWS-linked organization. A key or workspace ID copied from your pre-existing Claude Console account belongs to the wrong organization for this setup.